A '+' in front of a branch name in `git branch -v` output signals that the branch has a worktree associated with it, and the order of cleanup for such a branch is worktree removal first, branch deletion second. That rule comes from the instructions of `clean_gone`, the command in the commit-commands plugin of anthropics/claude-plugins-official that deletes local branches marked [gone] after their remote counterparts have been deleted.